**Mapping transaction types to the chart of accounts**

Crypto organizations on the TRES Finance platform can create accounting rules for ERP, or enterprise resource planning, with guidance inside Claude Code. The stated approach is a layered rule engine under which every transaction type is matched to its correct entries in the chart of accounts. This guidance comes from the TRES Finance Plugin, through its skill `tres-erp-rule-suggestions`.